**Migration note: adapting a chat exporter to projects in the Compliance API (JavaScript)**

Code that already exports Claude Enterprise chats through the Compliance API can't page through projects unchanged. A project groups related chats with custom instructions, knowledge base content, and attached files or text documents. Four endpoints expose it: List projects, Get project details, List project attachments, and Get project document content. They also serve the new projects experience, in which Claude runs the work in remote sessions.

Three habits need to change.

**Cursors.** Chats and the Activity Feed page with `first_id`/`last_id` cursors. The project and attachment lists return an opaque `next_page` token, which goes back as the `page` query parameter.

**The exit test.** A page with fewer entries than `limit`, or with none, can still have `has_more` set to `true`. Only `has_more: false` ends the loop.

**Order.** Projects arrive by creation date ascending. Attachments arrive by `created_at` ascending, with `id` breaking ties, but a project in the new projects experience returns its attachments by file path.

This JavaScript function calls the HTTP endpoint directly, using a Compliance Access Key with the `read:compliance_user_data` scope:

```javascript
async function listAttachments(projectId) {
  const base = `https://api.anthropic.com/v1/compliance/apps/projects/${projectId}/attachments`;
  const all = [];
  let page = null;
  while (true) {
    const url = new URL(base);
    if (page) url.searchParams.set("page", page);
    const res = await fetch(url, {
      headers: {
        "x-api-key": process.env.ANTHROPIC_COMPLIANCE_ACCESS_KEY,
        "anthropic-version": "2026-10-21",
      },
    });
    if (!res.ok) throw new Error(`HTTP ${res.status}`);
    const body = await res.json();
    all.push(...body.data);
    if (!body.has_more) return all;
    page = body.next_page;
  }
}
```

The loop never inspects `body.data.length`, and it passes the token along without parsing it. A caller that wants attachments in date order for every project should sort the returned array itself.